**Why a delegation can appear as `Task()` in a log**

A reader following the Claude Cookbook's chief of staff agent may look for an Agent call in the output of the last demo and find this line instead:

```
Using: Task()
```

That entry marks the moment the main agent hands work to a subagent, a helper agent running in a separate context. Both names refer to one tool of the Claude Agent SDK (used from Python in this example): claude-agent-sdk versions before 0.2 called it Task, and it is now the Agent tool. The earlier name remains valid.